`AnthropicBedrock()`, imported from the `anthropic` Python package, builds the client that talks to Claude Managed Agents on Amazon Bedrock (beta).

```python
from anthropic import AnthropicBedrock

client = AnthropicBedrock()
```

The constructor call above passes no credentials, because the client locates them through the default AWS credential chain. Its Claude Managed Agents requests go to `https://bedrock.{region}.amazonaws.com/anthropic`, where `{region}` stands for the AWS region.